`claude_plugin_created` has two kinds of trigger on a Claude Enterprise organization's Compliance API Activity Feed. One is an upload that creates a plugin, made through the Plugins API or in claude.ai. The other is an accepted request to publish. Creation by a Git synchronization is excluded and emits only `claude_plugin_version_created`. A separate event, `marketplace_created`, is emitted when the first upload creates the library marketplace.